`without_keys` is the command prefix that `run_bash` places before every model-requested shell command in Anthropic's Python orchestration mode example for the Claude API (`claude-opus-5-6`). It uses `env -u` to unset `ANTHROPIC_API_KEY` and `ANTHROPIC_AUTH_TOKEN`. Bash then starts with `--norc`, skipping `~/.bashrc`, which could export the keys again. The measure keeps API credentials out of the command's environment, but it is still not a sandbox, and the function is example code only.

```python
without_keys = ["env", "-u", "ANTHROPIC_API_KEY", "-u", "ANTHROPIC_AUTH_TOKEN"]
proc = subprocess.run(
    [*without_keys, "bash", "--norc", "-c", command],
    cwd=WORK_DIR,
    capture_output=True,
    text=True,
    errors="replace",
    timeout=BASH_TIMEOUT_SECONDS,
)
```